**Q: Claude made me a destination comparison spreadsheet, but it treats every factor equally and I mostly care about eating well and seeing museums. Do I have to start over?**

No, just continue the same conversation in the Claude app. Through follow-up prompts, Claude can reweight the analysis, add new dimensions, or adjust the criteria to match your priorities. For your case, try:

> The current ratings weigh all factors equally, but I care most about culture and food. Can you add a 'weighted score' column that emphasizes those dimensions? Also add a 'language barrier' rating since I don't speak these languages.

The same approach works if adventure activities or family-friendliness matter more to you.